A robotics club's mentor reviews the container that students built for their code-testing agent. It runs as root, its whole filesystem is writable, and it can reach any address. The students assumed Anthropic would lock it down.

With Claude Managed Agents, that holds only for `cloud` environments, where Anthropic handles container lifecycle, hardening and networking. The students created this instead, using the Python SDK:

```python
environment = client.beta.environments.create(
    name="self-hosted", config={"type": "self_hosted"}
)
```

Choosing `self_hosted` moves all three duties to them, and the config has no pool, capacity or networking sub-fields. The recommended hardening is to run as non-root, use a read-only root filesystem and drop capabilities. Outbound traffic is whatever their VPC or firewall permits, with no default restriction. The exceptions are `web_search` and `web_fetch`, which run on Anthropic's servers and are restricted per tool or turned off.